# How a claude.ai login ends in Claude Code

A claude.ai login that Claude Code has stored does not last forever. It has two end dates, an earlier one and a later one, and its final stretch has two stages: a warning period and the expiry itself.

**The warning.** From the earlier end date onward, Claude Code displays a notice with wording such as `login expires in 3 days`. Typing `/login` renews the login. This notice is shown only while a claude.ai login is the credential in active use, so a session authenticated another way never displays it.

**The expiry.** When the stored login has run out and cannot be refreshed, `/login` signs you in again. Until you do that, or move to Claude Console billing, the outcome depends on what else is saved on the machine:

- With no other credential, model requests fail with `Login reached its time limit` or `Login expired`.
- With another credential, for example a profile (a named credential configuration file) written by `ant auth login`, requests can go out under that credential. The organization it belongs to is then billed.

A second credential is not a dependable fallback on a Team or Enterprise plan, where requests can fail with those same two errors even though another credential is saved.

**Sessions nobody is watching.** People who leave Claude Code running unattended should renew ahead of time. After a claude.ai login expires, a Remote Control session can stop working until you sign in again. A background session in agent view makes no further progress unless another credential is available to it.